Yuki is designing a writing assistant for a magazine's editors. In testing, the model called an outside service and included several paragraphs of an unpublished draft in the arguments. The editor saw only a spinner and never knew what had been sent.

The assistant is a Model Context Protocol (MCP) client, the side that sends tool calls to servers. MCP tools are model-controlled, meaning the language model can discover and invoke them automatically. The security considerations in specification version 2026-07-28 give clients two recommendations that apply here. Clients SHOULD prompt for user confirmation on sensitive operations. They SHOULD also show tool inputs to the user before calling the server, to avoid malicious or accidental data exfiltration, which is data leaving without the user intending it.

Yuki adds a panel that displays the arguments before each call goes out, plus approve and deny buttons for sensitive operations.